An operating partner auditing a portfolio company's buyout workbook finds three oddities: two totals that should match don't, one year's opening balance differs from the previous year's close, and a cost line is being added instead of subtracted.

The lbo-model skill in Anthropic's financial-services repository (model-builder plugin) lists each of these among common errors in LBO (Leveraged Buyout) models, with a fix. When sections don't balance, one item should be the plug, calculated as the difference. When a roll-forward doesn't tie, meaning its beginning balance isn't equal to the prior ending balance, the remedy is to verify the links between periods. When sign conventions are inconsistent, so that additions become subtractions or vice versa, the remedy is to follow the template's convention consistently throughout the model.